Three hundred lines is the length target for the part of a generated protocol that describes how the intervention is administered, with one version written for devices and a separate one for drugs and biologics. That part is subsection 6.1, Study Intervention(s) Administration. It belongs to a section of roughly 1,000 lines whose content depends on how complex the intervention is: Section 6, Study Intervention, produced by Step 3 of Anthropic's clinical-trial-protocol skill in the anthropics/healthcare GitHub repository.